Four engineers on a retail forecasting team each call a different outside language model from their Domino projects, and each keeps a separate key. Their lead would like one place to manage the keys and see how much the models are being used.

Domino AI Gateway addresses this, and the Domino Data Lab plugin for Claude has a component about it called domino-ai-gateway. The component covers accessing external LLM (large language model) providers through the gateway. The plugin's marketplace listing describes Domino AI Gateway as "a secure proxy with centralized API key management, usage monitoring, and compliance." Centralized key management answers the scattered keys, and usage monitoring answers the visibility question. Supported providers include OpenAI, AWS Bedrock, Azure OpenAI, and Anthropic. The lead can add the plugin with "Add to Claude" at claude.com/marketplace/plugins/dominodatalab.